"We marked only the catalog rules for reuse, so why does editing a tool matter?" asks a developer on a public library's search assistant. The rules sit in the first message with `cache_control`, and a test run that changed one tool definition processed everything afresh.

In prompt caching on the Messages API, an entry is never a single block in isolation. It holds the full prefix in a fixed order: `tools`, then `system`, then `messages`, up to and including the block designated with `cache_control`. The tool definitions and system prompt are therefore part of what was cached along with the catalog rules.

On each request, the system checks whether that prefix is already cached from a recent query. If so, the cached version is used. If not, as after the tool edit, the full prompt is processed and the prefix is cached once the response starts.